Working with the local camera device, the gallery's video order or a remote camera requires going one step past the video controller in the Zoom Windows Meeting SDK. As mapped by the Zoom plugin in the knowledge-work-plugins repository from Anthropic, the local device is reached with `GetMyCameraController()`, gallery order with `GetSetVideoOrderHelper()` and the remote camera with `GetMeetingCameraHelper()`. The shared parent of the three comes from `IMeetingService` → `GetMeetingVideoController()`.